One business has two revenue lines. Retailers use its product-description app, and other companies pay it for Claude API access through its gateway. The developer registering both groups with Anthropic needs a way to mark the difference.

The `access_type` field on a Claude Platform user profile, the record that attributes traffic to one end customer, does this. The value `application` is for an end customer who uses your product, and it is set when the field is omitted. The value `passthrough` is for a company that buys API access from you. It isn't the default, so it has to be sent.

Retailers need no `access_type`. A gateway buyer is created like this with the Python SDK:

```python
client = anthropic.Anthropic()

profile = client.user_profiles.create(
    access_type="passthrough",
    external_user_details={"reference_id": "cust-8f2a1c", "country": "US"},
)

print(profile.id)
```